The tokenizer of a Claude model determines how much text a given number of tokens holds. With the current tokenizer, introduced with Claude Opus 4.7, 1M tokens equals roughly 555k words or 2.5M Unicode characters. Models that came before Claude Opus 4.7, Claude Opus 4.6 among them, fit about 750k words in the same 1M tokens. For a smaller span, 200k tokens is roughly 150k words.